Claude Motion (beta, Team and Enterprise plans) builds each animation as code, and this makes precise edits possible. A user can alter a single detail, for example one word, one number, or the timing, while the remainder of the animation stays as it was. A request like "Change the Q3 number to 18%" updates that figure and leaves the other content in place.